# Timeline: trimming history around a long data migration

A database agent on the Claude Messages API uses async tools together with the `compact_20260112` edit, which compacts the conversation at a token threshold. An async call first gets a running result (a `tool_result` with `status: "running"`) and then a late result with its outcome. The wait tool is how Claude pauses until a result arrives.

1. **A tool is added.** A `tool_addition` block defines the custom tool `migrate_table`. Tools defined this way can have async calls, so the application answers the first call with a running result.
2. **A `compaction` block arrives with `content` set to `null`.** No summary was generated, the API ignores the block, and nothing was compacted. The original messages stay.
3. **A second block arrives with a summary.** Ordinarily the messages before it could go. The migration's latest result before this block has `status: "running"`, though, so the call was running at the block and the application keeps those messages, even after the migration ends. If they were missing, a request with a later result of that call would return a 400 error.
4. **The tool is withdrawn.** A `tool_removal` block removes `migrate_table`, and the call still accepts its final late result. The wait tool has to remain available after the last message of any request with a running or late result; otherwise the request returns a 400 error.
5. **A third block has a summary, and no call was running at it.** All messages before this block can now be dropped. Doing so also undoes the `tool_addition` and `tool_removal` blocks among them.

Had the block in step 3 contained no summary, the call would still have accepted its later results as usual, provided that the messages were kept.